`ANTHROPIC_BASE_URL` and `ANTHROPIC_AUTH_TOKEN` are the two environment variables an administrator sets to try Claude Code through an LLM gateway before distributing anything. The test uses the same configuration that the rollout will deliver to every machine. In Bash or Zsh, with a gateway-issued key in place of `<developer-key>`:

```bash
export ANTHROPIC_BASE_URL=https://llm-gateway.example.com
export ANTHROPIC_AUTH_TOKEN="<developer-key>"
```

Type them straight into a terminal, not into a `.env` or settings file. They then last only for that terminal session, and closing it returns the machine to its normal configuration. For a gateway that reads the `x-api-key` header, set `ANTHROPIC_API_KEY` in place of `ANTHROPIC_AUTH_TOKEN`.